**Credentials for `@zoom/rivet`: which ones, and when?**

The Rivet SDK preflight runbook in the partner-built Zoom plugin (Anthropic's `anthropics/knowledge-work-plugins` repository) lists them by situation:

- `clientId` and `clientSecret` are needed for each module's auth flow.
- `webhooksSecretToken` is used for webhook verification and is required for receiver flows, where the app receives events.
- `accountId` is needed for S2S modules.
- `redirectUri` and `stateStore` are needed for User OAuth modules.

An app that combines a User OAuth module with an event receiver therefore has to supply `clientId`, `clientSecret`, `redirectUri`, `stateStore` and `webhooksSecretToken`.